A florist network's delivery-estimate function can be slow before holidays. When it finally returns, sending the estimate back to the agent occasionally raises an exception, and the Python process loses track of the whole job.

Claude Managed Agents (beta) can refuse a custom tool result that comes late. A custom tool is one that the client runs in response to an `agent.custom_tool_use` event. One refused answer need not end the event loop, so catch the error around the answer:

```python
case "agent.custom_tool_use":
    try:
        answer_call(event)
    except anthropic.BadRequestError as error:
        print(f"  Answer to {event.name} refused: {error.message}")
```

`answer_call` stands for the florist's own code. It checks `evaluated_permission`, sends any `user.tool_confirmation`, runs only allowed calls, and sends `user.custom_tool_result`. After a refusal, the handler logs `error.message` and the loop moves on to the next event in the stream.